Eight attributes describe each agent that the public beta Anthropic Terraform provider lists, and none of them can be set by a configuration. An agent is uniquely identified by `id` and labelled for people by `name`. Three timestamps appear as `created_at`, `updated_at` and `archived_at`, and the remaining attributes are `model`, `resource_arn` and `version`. Together they make up one entry in the `items` list of `anthropic_beta_bedrock_agents`.

```hcl
data "anthropic_beta_bedrock_agents" "listing" {}

output "agent_ids" {
  value = data.anthropic_beta_bedrock_agents.listing.items[*].id
}
```